# The configuration file behind the law-student plugin

In Anthropic's claude-for-legal repository, the law-student plugin keeps several records for a student: a profile of classes, exam dates, weak areas and learning style, along with a study plan, per-subject outlines, flashcard buckets and a practice-exam log. The plugin's setup skill, `cold-start-interview`, learns the student's study style, subjects and exam schedule and writes them into a plain-text file, a CLAUDE.md, that the plugin consults every time. Anything in it can be changed afterward.

The file matters because each of the plugin's commands reads from it. The skill explains that generic settings yield a default outline format, a default drill intensity and exam forecasts calibrated to no one's actual classes. Outputs match the student's classes more closely as the answers get more specific and as more outlines, graded essays and old exams are uploaded.

Two rules govern what may enter the file. The first concerns origin. According to the skill, setup builds a fresh study profile from the student's answers only, and it does not read personal Claude history, other conversations or the home-directory CLAUDE.md. If a class or a bar date came up earlier in the same conversation, Claude is to ask before folding it in. Nothing is added unless the student types or approves it.

The second concerns accuracy. When a student supplies a rule citation, statute number, case name, deadline, threshold, jurisdiction or registration number, and it is something Claude can sanity-check, the check comes before the write. A conflict with Claude's understanding or with something the student pasted is raised for confirmation under the tag `[premise flagged — verify]`. The stated reason is that a wrong fact written into CLAUDE.md propagates into every future output.